**From authentication approach to menu value in Claude Desktop on 3P**

An administrator who has decided how Claude Desktop on 3P will authenticate to Google Cloud's Agent Platform has to find the matching option in the app. A service-account key file corresponds to **Cloud vendor profile**. Users signing in with Google accounts inside the app correspond to **Interactive sign-in**. Corporate identities from a third-party identity provider, through in-app Workforce Identity sign-in, call for **Workforce Identity**. A credential helper, an executable that prints a bearer token, calls for **Helper script**. All four are values of **Credential kind** in the **Vertex AI credentials** card.